**Didit: an identity and fraud plugin for Claude**

Didit is a plugin listed in the Claude marketplace under the description "Verify identities, screen for fraud, and monitor transactions in natural language." It works through an MCP server. MCP, the Model Context Protocol, is the means by which an outside service offers its tools to Claude. According to the listing, the Didit MCP server gives Claude access to a complete identity and fraud stack over natural language, so a user states a request in ordinary words and Claude works through Didit's tools.

The first part of that description concerns individual people. The listing names three methods for verifying an identity: ID checks, biometric liveness and face matching. In general terms, an ID check examines an identity document, a liveness check tests whether a real person is present, and face matching compares one image of a face with another.

Screening and monitoring form the second part. The listing says that the server screens four kinds of subject, namely people, companies, wallets and transactions, and that it screens them for two kinds of risk: AML (anti-money laundering) risk and fraud risk.

The listing also puts figures on the reach of the service. It claims coverage across 220+ countries, 14,000+ document types and 48+ languages, and it adds 500 free verifications every month. These numbers are the listing's own claims about Didit.